# Design note: a daily cost export with a tenant usage key

**Goal.** Each day, pull yesterday's estimated cost for every organization in our Claude for Government tenant. The job calls the Analytics API with a tenant usage key, a beta key type that reads usage and estimated cost across a tenant's organizations.

**Schedule.** The job starts after 01:00 UTC. Yesterday becomes readable at 01:00 UTC today, and until then a range that covers it returns a 400 error with the code `day_not_settled`. If the job meets that code, it either sends the request again after 01:00 UTC or ends the range before the day that the error message names. Today (in UTC) is left out of any range that includes it.

**Date handling.** The job builds `starting_at` and `ending_at` at midnight UTC, such as `2026-10-01T00:00:00Z`, and never from the server's local midnight. It omits `time_bucket_width`, and `1d` is the only value it would ever send. These are the same corrections that a 400 `whole_days_only` error calls for.

**Throughput.** The tenant's usage keys together allow at most six requests per minute, with at most two running at the same time. We use one worker that spaces requests at least ten seconds apart. Other teams' tenant usage keys draw on the same six requests, so we agree on run times with them.

**Key failures.** A 401 error with the message `invalid or revoked admin API key` stops the job and alerts a tenant administrator, who checks the stored key or creates a new one.

**Records.** A day's figures can still rise after `data_refreshed_at` reaches the `ending_at` that we sent, so the job keeps a copy of the figures that we report.